An MCP server or tool list cannot be changed under an agent that is mid-task in the Claude Managed Agents beta. The order of operations is to interrupt the session, so that it is `idle`, and then call `sessions.update()` with the new `tools` or `mcp_servers`. Check beforehand whether async tools are involved, because an agent that is only waiting on such a call can still show as busy, and the interrupt puts an end to that work. The status that calls for this step is `running`.